A ticketing company has a Ruby storefront, a PHP partner portal and a Rust worker, all asking Claude for the same JSON shape. While porting the Ruby call, a developer looks for where the format type belongs in the other two languages.

All three use structured outputs on the Claude API, which hold the response to a JSON schema, here sent as raw data. In the Claude Ruby SDK the format is a plain hash that spells out `type: "json_schema"`. The PHP and Rust SDK calls are handed only the schema.

Ruby:

```ruby
output_config: { format: { type: "json_schema", schema: schema } }
```

PHP:

```php
outputConfig: OutputConfig::with(format: JSONOutputFormat::with(schema: $schema)),
```

Rust:

```rust
let format = JsonOutputFormat::new(json!({
    "type": "object",
    "properties": { "name": { "type": "string" } },
    "required": ["name"],
    "additionalProperties": false,
}));
```

The `"type": "object"` in the Rust snippet belongs to the schema itself and is a different key from Ruby's format-level `type`.